**Short on ML expertise and launch time**

Suppose a small team must start moderating user comments soon and has few engineers with machine learning experience. A traditional ML build would call for that expertise along with significant engineering resources and infrastructure costs, and relying on human moderators would be more expensive still. The option suited to these constraints is Claude, which can get a sophisticated moderation system running much more cheaply and in significantly less time.